A deal for a warehouse-planning copilot has stalled. The buyer wants Claude's most capable models in the product, and its security team has two open questions for the vendor: where is the safety data stored, and who reviews it?

Enterprise Frontier Safeguards (EFS) is made for this case. A company that serves Claude to its own customers can offer EFS so that eligible customers use the supported Claude models while their safety data sits in a bucket. Either the vendor or the customer holds that bucket, and the holder's team reviews what safety monitoring finds. The copilot vendor can therefore answer both questions with a named party: itself or the buyer.

Offering EFS to customers is in beta, and the vendor needs Anthropic's approval to offer it.